**Code review: a Python launcher for per-session Claude Managed Agents sandboxes (beta)**

The change adds a host process that claims self-hosted work and starts a container for each session. The submitted fragment:

```python
SANDBOX_ENV = (
    "ANTHROPIC_ENVIRONMENT_ID",
    "ANTHROPIC_ENVIRONMENT_KEY",
    "ANTHROPIC_WORK_ID",
    "ANTHROPIC_SESSION_ID",
    "ANTHROPIC_WORK_SECRET",
)

async for work in client.beta.environments.work.poller(
    environment_id=environment_id,
    environment_key=environment_key,
):
    print(f"claimed {work.data.id} with {work.secret}")
    await launch_container(work)
```

**Remove the environment key from the list.** Whatever the worker has in its environment, the agent's commands can read. This key reaches all sessions in the environment. The work item's secret is the credential to forward, and an API key should never be forwarded either.

**Stop printing the secret.** It must never be logged, and it should enter only the sandbox that serves its session.

**Add `auto_stop=False`.** The container that gets launched is responsible for the stop call.

**Add `ANTHROPIC_BASE_URL`.** It is forwarded only when the host sets it.

The revised version:

```python
SANDBOX_ENV = (
    "ANTHROPIC_ENVIRONMENT_ID",
    "ANTHROPIC_WORK_ID",
    "ANTHROPIC_SESSION_ID",
    "ANTHROPIC_WORK_SECRET",
    "ANTHROPIC_BASE_URL",
)

async with AsyncAnthropic(auth_token=environment_key) as client:
    async for work in client.beta.environments.work.poller(
        environment_id=environment_id,
        environment_key=environment_key,
        auto_stop=False,
    ):
        print(f"claimed session {work.data.id}")
        await launch_container(work)
```

On the host, `environment_key` still comes from `ANTHROPIC_ENVIRONMENT_KEY`, and it serves as both the client's `auth_token` and a poller argument. Annotate `work` as `BetaSelfHostedWork`, imported from `anthropic.types.beta.environments`. The launcher should build its environment like this, then name each `SANDBOX_ENV` entry with `-e` on `docker run --rm --detach` or pass it through a custom launcher:

```python
env = os.environ | {
    "ANTHROPIC_WORK_ID": work.id,
    "ANTHROPIC_SESSION_ID": work.data.id,
    "ANTHROPIC_WORK_SECRET": work.secret or "",
}
```